A learning and development specialist wonders why colleagues prefer one chat assistant over another, and whether technical ability is the whole explanation. Anthropic's customer story about Canva, the design and collaboration platform, points to factors beyond technical capability. It names Claude's approachable interface and its communication style as key differentiators at Canva. Samantha Garrett, head of Canva's internal AI Solutions team, described what employees noticed: "People can't pinpoint it, but Claude has this vibe in the way it responds. The way it communicates leaves you feeling warm afterwards." This is Garrett's account of her colleagues' impressions. By her telling, people at Canva responded to the way Claude communicated even when they could not say exactly what they liked about it.